Claude Haiku 5.5 (`claude-haiku-5-5` on the Claude API) has a retirement commitment from Anthropic: the model will be retired no sooner than October 7, 2027. The date marks the earliest possible retirement, not a scheduled one. It falls exactly one year after the model's release on October 7, 2026.